Asana's path from early AI experiments and prototypes to production-ready AI systems, including AI Studio with agentic workflows, is one of the subjects of an on-demand webinar on claude.com. The account comes from inside the company: the speaker is Asana's AI Studio Product Lead, Tony Chang. He gives it in the session titled "How Anthropic and Asana transform work at scale with AI agents."